**Setup checklist before operating linked customers (Claude Platform OAuth)**

Work through this list before your back end starts managing customers linked to your OAuth app.

**1. Accept the release status.** Claude Platform OAuth is a Beta Service. It is prerelease software, provided under your agreement with Anthropic (for example, the Commercial Terms of Service) and the Service Specific Terms. Endpoints, parameters and behavior can change, and it might not be suitable for production use.

**2. Confirm that two IDs were saved per customer at link time.** The `uprof_…` ID names the user profile that you created in your organization. The `ocon_…` value is the `connection_id`: it names the connection, the record tying the customer's Claude organization to that profile.

**3. Prepare the operator service account.** Status checks and the unlink endpoint need its access token from Workload Identity Federation. The federation rule that issues the token must carry the `workspace:developer` scope, which is the default.

**4. Prepare client authentication.** Unlinking through `auth.claude.com` uses a client assertion, a JWT for your app's **Expected audience**. This Python request reads it from the file named by `CLIENT_ASSERTION_FILE`:

```python
import os
from pathlib import Path

import httpx2  # comes with the Anthropic SDK

assertion_file = Path(os.environ["CLIENT_ASSERTION_FILE"])

response = httpx2.post(
    "https://auth.claude.com/v1/oauth/revoke",
    json={
        "connection_id": "ocon_01HV9Z",
        "client_id": "clid_01ABcDeFgHiJkLmNoPqRsTuV",
        "client_assertion_type": "urn:ietf:params:oauth:client-assertion-type:jwt-bearer",
        "client_assertion": assertion_file.read_text().strip(),
    },
    timeout=10,
)
```

Where one of Anthropic's samples has the placeholder `YOUR_CLIENT_ASSERTION_JWT`, paste the assertion there. Unlinking stops new requests that bill the customer until you exchange the code of a new approval.

**5. Obtain an Admin API credential** if your back end will read customers' usage.